A grocery delivery company attaches extra headers to its dispatch agents' model calls. Over time, its configuration picked up `x_api_key`, plus one team header entered twice, once with underscores and once with hyphens. After moving self-hosted Claude Managed Agents from 0.18.0 to 0.20.0, the server won't start.

These entries live in the `inference.headers` setting, which 0.20.0 treats differently from 0.18.0. The 0.20.0 server reads an underscore in a header name as a hyphen. It also doesn't start with a reserved or repeated name.

The configuration breaks both rules. `x_api_key` becomes `x-api-key`, which is reserved, so the developer deletes it. The two team headers differ only by `_` and `-`, which makes them a repeated name, so the developer keeps one and removes the other. These edits go in the new release's files.